**Q: I'm writing types for an MCP implementation. Are request IDs always integers, and what counts as a JSON value?**

Request IDs are not limited to integers. In the Model Context Protocol (MCP) 2026-07-28 schema, `RequestId`, the ID that uniquely identifies a JSON-RPC request, can be a string or a number. `ProgressToken`, which ties progress notifications back to the request they describe, has the same two options, so your parser should accept both forms for each.

`JSONValue` is broader: a string, a number, a boolean, null, a `JSONObject` or a `JSONArray`. Written as the schema defines them:

```ts
JSONValue: string | number | boolean | null | JSONObject | JSONArray
RequestId: string | number
ProgressToken: string | number
```

A `JSONObject` maps string keys to `JSONValue` entries, and a `JSONArray` is a list of them.